**Q: Can Claude Managed Agents use a sandbox that we host ourselves? We write everything in TypeScript.**

Yes. The Anthropic TypeScript SDK added support for self-hosted sandboxes in Claude Managed Agents in version 0.97.0, released on 2026-05-19, and that release included sandbox helpers.

Memory for those sandboxes came three months later. Version 0.120.0 (2026-08-19) added self-hosted sandbox memory, together with web search configuration for Managed Agents. Pick your minimum version by what you need: 0.97.0 is enough for self-hosted sandboxes and their helpers, while self-hosted sandbox memory or the web search config calls for 0.120.0 or later.